Sessions in Claude Managed Agents (beta) are stateful resources. A session's transcript persists until you delete it, so removing it is an action left to the developer. As for zero data retention (ZDR), Managed Agents is not eligible, and the one exception is self-hosted Managed Agents under Legacy ZDR. The `/v1/sessions` endpoint is among those to which these terms apply.